**allowed_callers and the code execution tool**

`allowed_callers` is the tool-definition field that marks a tool as callable from Claude's script in programmatic tool calling. It names the code execution tool at version `code_execution_20260120` or later, and that code execution tool must also appear in the tools list. In Python for the Claude Messages API, where `MY_TOOL` is an existing tool definition:

```python
TOOLS = [
    {"type": "code_execution_20260120", "name": "code_execution"},
    {**MY_TOOL, "allowed_callers": ["code_execution_20260120"]},
]
```

Claude Haiku 4.5 doesn't support the feature, and as of October 2026 neither do tools marked `strict: true`.